The PAR (pushed authorization request) endpoint of Claude Platform OAuth (beta) receives the complete set of authorization parameters and answers with HTTP 201, returning `request_uri` and `expires_in`. The app then sends the person's browser to the authorization endpoint, which is the approval page. Only `client_id` and the returned `request_uri` go with that visit:

```text
https://auth.claude.com/oauth/authorize?client_id=YOUR_CLIENT_ID&request_uri=REQUEST_URI_FROM_PAR
```